`MessageCreateParams::builder()` assembles a Claude request in the Anthropic Rust SDK, including requests bound for Amazon Bedrock. It lives in `anthropic::types::messages` with `MessageParam`, whose `user` function creates a user turn. The finished params go to `client.messages().create`, and `message.text()` returns the reply's text.

```rust
use anthropic::types::messages::{MessageCreateParams, MessageParam};

let params = MessageCreateParams::builder()
    .model("global.anthropic.claude-opus-4-6-v1")
    .max_tokens(256)
    .messages([MessageParam::user("Hello, world")])
    .build();
let message = client.messages().create(params).await?;
println!("{}", message.text());
```

For this model, as for others numbered 4.6 or lower, the Bedrock `client` must be built with `.default_header("anthropic-version", "bedrock-2023-05-31")`.